A travel-planning startup has one itinerary agent that serves all of its users. For a single trial run, a developer wants different instructions, and her first idea is to create a near-duplicate agent just for the experiment.

In Claude Managed Agents, `model`, `system_` and `tools` are set on the agent object, where `system_` is the Anthropic Ruby SDK's name for the system prompt. A session can override them by using the `agent_with_overrides` form of the `agent` parameter of `client.beta.sessions.create`. Such an override holds for that session only.

This suits her trial, because the changed instructions apply to the one run and other sessions keep using the agent as it was defined. A lasting change is a different operation: calling `client.beta.agents.update` with a change creates a new version of the agent. For a one-session difference in model, system prompt or tools, `agent_with_overrides` makes the duplicate agent unnecessary.